# Worked example: watching a long refactor in Claude Code

Priya runs Claude Code 2.1.98 (April 9, 2026) in a linked git worktree. She has asked for a large refactor that involves subagents and a background build script, and she has four questions while it runs.

**"What is the build script reporting?"** Version 2.1.98 added the Monitor tool, whose job is to stream events from background scripts. It is the tool that suits her build.

**"Which subagents are working right now?"** She opens `/agents`. The 2.1.98 release gave it a tabbed layout, and its Running tab shows the live subagents. In the Library tab she finds two added actions, Run agent and View running instance. An earlier addition, from 2.1.97 (April 8, 2026), marks agent types that have live instances with `● N running`, where N is the count.

**"Can I see less detail?"** Priya works in `NO_FLICKER` mode, for which 2.1.97 added a focus view. Pressing `Ctrl+O` toggles it. The view is reduced to three things: her prompt, a one-line tool summary with edit diffstats (short statistics on what the edits changed), and the final response.

**"Is my status line current?"** Her status line command prints information that changes during the run. She sets `refreshInterval`, the status line setting from 2.1.97 that re-runs the command every N seconds. Her command also reads `workspace.git_worktree` from the status line JSON input. Since her directory is inside a linked git worktree, the field is set, and she uses it to mark this terminal as the refactor checkout.